**How far can I trust the number from Claude's token counting endpoint? I'd like to fill prompts right up to my size target.**

Trust it as a close estimate rather than an exact value. The `input_tokens` figure that `messages/count_tokens` returns before sending may not match the number of input tokens used when the message is actually created; in some cases the two differ by a small amount. It works well for fitting prompts to a length, managing rate limits and costs, and routing between models, but logic that depends on an exact match can fail. Count against the model you intend to use, since a count measured on a model with a different tokenizer can be off by far more.